**`POST /data_sources/{id}/query`**

`POST /data_sources/{id}/query` queries the rows of a Notion data source, the part of a database that owns a schema and rows. It returns page objects. The notion-api skill in anthropics/claude-tag-plugins shows every body field as optional:

```
{filter?, sorts?, start_cursor?, page_size?}
```

The endpoint also accepts a `filter_properties` query parameter, written `?filter_properties=PROPERTY_ID`, which can be repeated.